A team lead is planning an analyst's day during reporting season. She wants to know how the work on a post-results report is divided, how long gathering the material should take, and where the detailed steps are written down.

The earnings-analysis skill, from the earnings-reviewer agent plugin in Anthropic's GitHub repository anthropics/financial-services, divides the earnings update process into 5 phases. The first is Data Collection, which is allotted 30-60 minutes. In that phase Claude is told to search for the latest earnings and verify the dates of what it finds. The detailed search procedures and verification steps are kept in a separate file, `references/workflow.md`, which the skill points to. The later phases are Analysis, Chart Generation, Report Creation, and Quality Check & Delivery. For the opening stage, she can plan on half an hour to an hour.